**Troubleshooting Claude Code with environment variables**

**Symptom: Claude Code misbehaves, and you suspect a broken configuration.**
Start it in safe mode, which exists for troubleshooting a broken configuration:

```bash
export CLAUDE_CODE_SAFE_MODE=1
claude
```

When you launch with `--bg`, use the `--safe-mode` flag in place of the variable. Some managed configuration stays on in safe mode, so bear that in mind when reading the result.

**Symptom: `~/.claude.json` is damaged, and a `claude -p` job must keep going.**
Set `CLAUDE_CODE_RESTORE_CONFIG_FROM_BACKUP=1`. The non-interactive `claude -p` run restores the file from a backup and continues. You lose whatever changed after the backup was made. If the variable seems to have no effect, check two things: it requires v2.1.348 or later, and Claude Code ignores it in a settings file's `env` block.

**Symptom: tool calls are missing after an interrupted turn continues.**
When `CLAUDE_CODE_RESUME_INTERRUPTED_TURN` continues a turn that a previous session left unfinished, the interrupted tool calls can be dropped first. On v2.1.309 or later, `CLAUDE_CODE_RESUME_SHOWS_CUT_OFF_CALLS=1` retains them with a cut-off marking. The fix is partial: calls to subagents, skills, workflows, and tools that wait on a person are examples of calls that can still be dropped.

**Symptom: the mouse wheel scrolls too fast or too slowly in fullscreen rendering.**
Adjust the multiplier `CLAUDE_CODE_SCROLL_SPEED`, which takes any positive value up to 20. Too fast: terminals that already amplify wheel events respond to a fraction below 1, such as `0.5`, which slows accelerated trackpad and wheel scrolling. Too slow: `3` matches `vim` in a terminal that sends one wheel event per notch without amplification. In the JetBrains IDE terminal the variable is ignored, because Claude Code handles scrolling its own way there.